A data analyst using a browser agent to read long report pages wonders whether the model gets to see the newly revealed part of a page after moving down it. In the browser-use-demo from the anthropics/claude-quickstarts repository, it has since a change dated 10/14/25.

On that date the `_scroll` and `_scroll_to` methods in `browser_use_demo/tools/browser.py` were enhanced to return a screenshot after scrolling. A 0.5s stabilization delay was added before the screenshot is taken, so that the image shows the new viewport content, the viewport being the portion of the page currently visible. The changelog gives the purpose as providing visual feedback to the model after scroll actions, consistent with how the navigate action behaves. Copies of the demo from before 10/14/25 lack this change.